**I always took `invalid_grant` to mean "code expired." Is that a safe message to log for Claude's OAuth token endpoint?**

No, expiry is only one cause. At the code exchange, the Claude Platform OAuth (beta) token endpoint returns `invalid_grant` in any of these cases:

- The code expired or was already used.
- The person who approved the request has signed out.
- The `redirect_uri` or `code_verifier` doesn't match the code. This mismatch also uses up the code.
- The customer approved again with the same scopes while their connection has a refresh token.

The same error value can also come back on a refresh, when `grant_type` is `refresh_token` and no authorization code is involved. Log the grant type and the `error_description` from the JSON body alongside it.